Finishing a turn in Claude Code brings no announcement of what it cost for a person working in screen reader mode, the opt-in plain-text interface. The spending information arrives at the end instead, in the summary printed at exit. For accounts that show costs, that summary begins with a label that the screen reader announces and that can be found by searching the terminal's scrollback. The label is `Cost:`.